Claude Opus 5.5 at its default `medium` effort solved 92.8% of tasks on Anthropic's SWE-bench Pro subset, at $0.22 per solved task. Claude Fable 5.1 at its default `high` effort solved 92.3% in a single run, at $1.19. Opus 5.5 therefore cost about a fifth as much, and the two scores matched inside run-to-run noise. Both models largely saturate this subset, and its scores are not comparable to the public leaderboard.